**Since deferred tools get 16,384 characters, I put a keyword list at the very end of my long MCP tool description. Will Claude Code's tool search pick those words up?**

Only if they fall inside the shorter limit. Tool search is how Claude finds deferred MCP (Model Context Protocol) tools on demand in Claude Code. When it compares Claude's query with a tool's description, it reads no further than the shorter limit, which is 4,096 characters by default. The 16,384-character default governs how much description Claude sees once it loads the tool through tool search.

Move the words that Claude would be likely to search for toward the start of the description, alongside the other critical details.